**Seeing a chart or diagram within an answer**

A person who types "chart this data" or "show me how this works" into Claude gets a picture alongside the written explanation, inside the same response. That picture may be a chart, a diagram or an interactive explainer, and these are called inline visuals. They sit among several possible outputs: by default Claude replies with plain text in the chat, and depending on what the task needs it can instead produce an artifact, a file to download or a card.